Two subsidiaries of a commercial bakery each connect Claude to their ordering system, and both settings pages show the same prompt: "Use connect tokens for this tunnel". The shared ops team assumes one procedure will cover both.

It may not. For an MCP tunnel in Claude Enterprise, that message or a **Beta token** on the page in **Organization settings > Tunnels** matches two starting points:

- A `3.0.0-alpha` release of the chart, which follows the alpha release upgrade.
- Release 3.0.0 or later that was upgraded from alpha, which follows the standard upgrade to a new release.

The team has to find out which release each install runs. The banner or token guides the choice, not the **Beta** badge, and the research preview upgrade checks come first. One of those checks matters here: on release 3.0.0 or later, rotating the Beta token for an upgrade disconnects the tunnel clients that use it.